**Questions about models, tools and identity in a dynamic workflow run**

With dynamic workflows in Claude Managed Agents (beta), the session's agent writes a workflow and starts a run that spreads work across threads. A thread is a context-isolated event stream with its own conversation history.

*Which agent is behind a given thread?*
It is either an agent named in `workflows.predefined_agents` or an agent that the workflow itself defines. If the list is absent, every agent in the run is workflow-defined. You don't create the threads: the server adds them to the session when the workflow needs them.

*Can part of a run use a different model from the session's agent?*
A listed agent can. It runs with its own configuration, just as a roster agent does when a coordinator delegates to it. A workflow-defined agent always runs on the session agent's model.

*Who writes the system prompt of a workflow-defined agent?*
The workflow supplies it.

*Does a workflow-defined agent escape my permission policies?*
No. It receives the session agent's `tools`, `mcp_servers` and skills, and those tools keep their permission policies. Today it receives all of them, but the API doesn't promise the full set, so avoid a design that breaks if that changes.

*I already have a research coordinator with its own roster. May I list it as a predefined agent?*
No. Any agent with `multiagent` set, whichever of the two types it uses, is ineligible for another agent's `workflows.predefined_agents`. The same restriction keeps it out of another agent's roster.